While trimming clutter from a repository, a developer on a farmers-market vendor directory added a dotfile that Terraform had generated to `.gitignore`. Now each fresh checkout picks whichever release of the Anthropic Terraform provider is newest on that day.

The ignored file was `.terraform.lock.hcl`. When `terraform init` runs, it selects the newest release of the provider and records the choice there. Committing the file is what makes every laptop and build machine use the same release.

The repair is to take the file out of `.gitignore` and commit it. From then on, all machines stay on the recorded release until someone deliberately runs:

```bash
terraform init -upgrade
```